A narrowly scoped, per-server token is the credential to give a local Model Context Protocol (MCP) server. Each server receives a token of its own, with the smallest scope that works. An example is a fine-grained access token limited to one repository, used in place of your account-wide token. If such a token leaks, the leak is contained and the token can be revoked. Never reuse a personal broad-scope token across MCP servers.